Mei built a troubleshooting wizard for a bicycle repair shop's connector. It asks one question, waits for the answer, then asks the next, twelve times inside a single tool call. Customers chatting with Claude sometimes see the call fail near the end.

The wizard relies on MCP elicitation, where a remote MCP server asks the person for input during a tool call. Each `input_required` result, together with the call that answers it, is one round. In a Claude chat conversation, on specification version 2026-07-28, a server should keep to nine rounds in one tool call, because past that the call can fail.

Mei can combine related questions as fields of one form so that the wizard finishes within nine rounds. She should also avoid returning `input_required` with no `inputRequests` and no upload targets as a way to wait: Claude calls again at once, and each call uses up a round.